`MessageCreateParams.builder()` assembles a complete adaptive thinking request for the Claude API in Java. The example targets Claude Opus 5.6, allows 16000 tokens, enables adaptive thinking with summarized display so that thinking text is returned, and adds one user message. `MessageCreateParams`, `ThinkingConfigAdaptive` and `ContentBlock`, the type used to read the response, all come from `com.anthropic.models.messages`.

```java
import com.anthropic.models.messages.ContentBlock;
import com.anthropic.models.messages.MessageCreateParams;
import com.anthropic.models.messages.ThinkingConfigAdaptive;

MessageCreateParams params = MessageCreateParams.builder()
    .model("claude-opus-5-6")
    .maxTokens(16000L)
    .thinking(ThinkingConfigAdaptive.builder().display(ThinkingConfigAdaptive.Display.SUMMARIZED).build())
    .addUserMessage("What is 27 * 453?")
    .build();
```